Yusuf is making a small animated dial for a Claude Code pane that reacts to the pointer. He moved the drawing into its own file, tried to call `$.ui.log` from there, and found no `$` to call.

Animation and pointer input belong to the `Client` element, which works in the terminal and the Desktop app. It marks a region that a second file of the mod draws. That file receives no mods API. To reach the mod's hooks it posts data, which arrives as a `ui.message` event, so Yusuf does his logging in a hook for that event.

When the file fails to load, draw, or run, the hooks receive a `ui.fault` event, which requires Claude Code v2.1.289 or later. In the terminal, a dimmed line such as `my-mod: Client client/spinner.js: boom` replaces the region, and the rest of the drawing still shows.